When should an application throw away what the Claude API returned and hold back from running tools? One clear case is output that failed to match the developer's schema at any point. The response flags this in its `stop_reason` field, which records why the model stopped generating, using the value `schema_enforcement_failed`. This is the opposite instruction from `tool_use`, the value that tells the application to execute a tool and continue.